**`BM25Index` in Python**

`BM25Index` is the Python class that Anthropic's Claude with Google Cloud's Vertex AI course uses for BM25 lexical search, which matches exact terms. `BM25Index()` creates the store, `add_document()` adds each chunk as a dictionary with a `"content"` key, and `search()` runs the query.

```python
store = BM25Index()

for chunk in chunks:
    store.add_document({"content": chunk})

results = store.search("What happened with INC-2023-Q4-011?", 3)
```